**Long tool-call chains and update frequency**

A long chain of tool calls is one of the situations in which progress updates grow scarce. Progress updates, in beta on the Claude API, are short notes that models such as Claude Opus 5.6, Claude Sonnet 5.5 and Claude Fable 5 place in a `thinking` block ahead of a `tool_use` or `server_tool_use` block. An agent far into such a sequence writes them less frequently. One countermeasure is to ask for updates in the system prompt; the example "Reminding a quiet agent to send progress updates" describes another.